Webhooks on a Claude Security project, which notify another system when a new finding is added, are copied where possible when the project moves from the earlier version. Slack webhooks need no change. All others get a new signing secret and Standard Webhooks signatures. Until it's updated, a receiver that checks signatures refuses the messages, and they're dropped after a few retries. Claude Security is in beta on Enterprise plans.